**Q: My Snakemake pipeline fails with `Operation not permitted` when Claude Science runs it on my Mac. What should I change?**

Check two things. First, look at the project folder's name and use a folder whose name doesn't end in `.app`. With **Run directly on this Mac** or remote control, Claude Science (beta) runs code in a sandbox that blocks some file names Mac apps use, to help protect the Mac.

Second, if the workflow has a `resources` folder, change the `shadow` setting from this:

```
shadow: "shallow"
```

to this:

```
shadow: "full"
```

That second change applies only to workflows that include a `resources` folder.